# How to Form Inputs for the Managed Agents `bash` Tool

In Anthropic's beta Managed Agents API, the `agent_toolset_20260401` toolset includes a `bash` tool that runs shell commands in a persistent session. That session lives on the runner's side. The tool's input has three fields, `command`, `restart` and `timeout_ms`, and all three are optional.

**1. Run a command.** A normal invocation supplies `command`, a string holding the shell command to execute:

```json
{ "command": "ls" }
```

Leave `command` out only when `restart` is true.

**2. Limit how long one call may take.** Add `timeout_ms`, a number of milliseconds that applies to that call alone. This input sets a limit of 30 seconds:

```json
{ "command": "ls", "timeout_ms": 30000 }
```

The smallest accepted value is 0. Zero does not remove the limit: a call with `timeout_ms` set to zero falls back to the runner-wide tool timeout, exactly as a call that omits the field does.

**3. Start over with a fresh session.** Set `restart` to true and send no `command`:

```json
{ "restart": true }
```

This call restarts the persistent bash session instead of running anything.

**4. Continue working.** After a restart, send ordinary inputs again. Every later call that lacks `restart` runs against the fresh session.

The full input type is named `BetaManagedAgentsAgentToolset20260401BashInput`.